**Design note: where Claude in Chrome sits among an organization's controls**

This note summarizes, for Team and Enterprise admins, how Claude in Chrome (the extension that lets Claude read, click, and navigate websites) relates to controls an organization may already have.

**Permissions.** Granting someone Claude Cowork does not grant them Claude in Chrome. The extension carries a separate permission and takes nothing from a user's Cowork access, so the two need to be decided individually.

**Network.** The extension's chat traffic uses existing Claude endpoints: `claude.ai`, `api.anthropic.com`, and `platform.claude.com`. Controls already set on those hosts therefore govern the extension's chat traffic too.

**Organization binding.** An admin can limit which organization the extension may be used with. The mechanism is a Chrome enterprise policy named `forceLoginOrgUUID`, which the admin deploys.

**Data retention.** Zero data retention (ZDR) is not supported for Claude in Chrome. Claude Cowork has the same limitation.

**Credentials.** For tasks that require signing in, macOS users can use 1Password for Claude. 1Password enters the credential on the page itself, which keeps both the password and any one-time code out of Claude's view. An organization starts with this integration turned off.

Three of these items call for an admin action if the organization wants the behavior: deciding on the extension's own permission, deploying `forceLoginOrgUUID`, and enabling 1Password for Claude.